**Pairing session: tightening an inbox-sorting agent**

Tomás had built an agent on Claude Managed Agents (beta) that reads messages sent in by the public and updates a ticket record for each one. Ines went through the configuration with him.

**Ines:** Who writes the text that this agent reads?

**Tomás:** Anyone who emails us.

**Ines:** That makes it untrusted input, and your record-update tool has its `permission_policy` on `always_allow`. An agent that reads untrusted input shouldn't hold any `always_allow` tool that writes files, runs commands or changes records.

**Tomás:** Should everything go on `always_ask`, then?

**Ines:** No. The policy is set tool by tool, and `auto` is the recommendation for most. Keep `always_ask` for a tool whose changes outside the sandbox you can't undo, or one that relayed end-user text alone shouldn't trigger. You don't want an email by itself to change a record, so that tool qualifies.

**Tomás:** There are also tools enabled that it never uses.

**Ines:** Set `default_config.enabled` to `false` on the agent toolset. After that, enable only what the job requires.

**Tomás:** How will I know when a session stops?

**Ines:** Through webhooks. Raise an alert when a session goes idle, reaches its budget or terminates, and for an idle one, check the reason. Copy the events you want to keep into your own logs, and delete sessions once you're finished with them.

**Tomás:** And if I want every transcript looked at?

**Ines:** That's optional, and it's a job you run yourself. Schedule an offline review that reads the events of each session that went idle or terminated.